Compaction, context editing and an application-side prune were compared by Anthropic on an issue-triage agent, using an earlier Claude model without preserved thinking. The prune was a short function in the agent's own code that, at each task boundary, swapped every search result over 2,000 characters for a one-line extract. On the 20-issue run the levers saved little or nothing, and context editing added 73% to the cost. On a run with 2.6 times the tokens, compaction saved 32%, the prune saved 39%, and context editing made no difference.